**Security best practices for Claude Code hooks**

Claude Code hooks run automatically during a session, and command hooks carry the user's full permissions. Five security practices apply when writing them. Validate and sanitize inputs instead of trusting input data blindly. Always quote shell variables. Block path traversal by checking file paths for `..`. Specify full, absolute paths for scripts. Skip sensitive files such as `.env`, `.git/` and keys.

```bash
"$VAR"   # quoted: use this
$VAR     # unquoted: avoid this
```